**Q: 1-hour prompt cache on the Claude API: what's the price, and when does it win?**

Writes cost 2x with the 1-hour duration against 1.25x with the default; confirm both against current pricing. The premium buys nothing directly, so it pays off only through the cache misses it prevents. The typical winner is a loop that waits on a human between turns.

It loses in two situations. With gaps longer than an hour, the entry expires anyway and you've paid more than the default would have cost. With pauses well short of an hour, a keep-alive request sent with `max_tokens: 0` can be cheaper than the longer duration, and its edge grows on models whose cache reads are cheapest. Read prices differ by model, so run the comparison for yours.